A chess-annotation service caps each request by counting bytes, removing Claude's oldest reasoning until the total fits. Sometimes the cut lands between two pieces of reasoning that sit side by side in the same reply. The team compared requests with `prefix_diff.py`, the diff script used in preserved-thinking migrations, and saw nothing wrong.

The script does not test this rule, so a clean result proves nothing here. Preserved thinking on the Claude API checks `thinking` blocks together when they appear in one turn with no other block between them. Such a group has to be kept whole or left out whole.

The trimming code should therefore work on groups: walk each assistant turn, collect consecutive thinking blocks into one unit, and remove units oldest first. If the byte target falls inside a unit, the service drops the entire unit or keeps it all.